The new release's values files (Kubernetes), or `.env` and `compose.config.yaml` in the new Compose directory (Docker Compose), are overwritten if you repeat an upgrade of self-hosted Claude Managed Agents. Save copies before a rollback; the two Compose files might be the only place a secret is stored. Next, on Kubernetes, put the old server values file and every old sandbox values file in the top directory of the old release's archive. On Docker Compose, open the same two files in the old Compose directory, where the stack ran before the upgrade.